Claude Code applies its rules to the model's calls, but it does not apply the same rules to calls made by a settings hook or by a mod (a plugin built on a hooks module), since those calls are code that their author wrote. An organization under HIPAA can have such calls bound by its administrator's blocks and denies as well, with the organization's own code exempt. The mod that does this is called `hipaa-default`.